**Tool use in the Claude API: who runs the function**

Tool use is the Claude API workflow in which Claude asks for a function, called a tool, to be run on its behalf. Claude makes the request by responding with a tool use block. The developer's own code then executes the function and sends the results back to Claude. Returning those results completes the workflow, because it supplies Claude with the information it requested. With a tool such as `get_current_datetime`, the application runs the function and passes the time to Claude.